Before she wires a member lookup into her team's Terraform project, Hana, a platform engineer, wants a plain answer to one question: which details about a person come back? She plans to display a short profile as a Terraform output.

The Anthropic Terraform provider (public beta, source address `anthropics/anthropic`) documents this for its `anthropic_organization_user` data source. It exposes five read-only attributes, and each one is a String. `id` is the ID of the User, `name` is the User's name, and `email` is the User's email. `role` gives the User's organization role, and `added_at` records when the User joined the Organization. Because they are read-only, Hana references them rather than setting them:

```hcl
data "anthropic_organization_user" "teammate" {
  user_id = var.user_id
}

output "teammate_name" {
  value = data.anthropic_organization_user.teammate.name
}
```